**Has anyone actually tested edited history on Claude Fable 5.2? I'm wondering whether leaving off the beta header avoids the error.**

It was tested, and leaving the header off made no difference. On 2026-11-25, on the Claude API, Claude Fable 5.2 was sent a conversation whose earlier content had been changed after thinking blocks were produced. With `prefix_mismatch_behavior` set to `"error"`, the request returned a 400. With the field unset, it also returned a 400, both with and without the beta header. Only `"drop_block"` let the request through: the thinking that no longer matched the conversation before it was dropped with reason `prefix_binding_mismatch`. Of the three settings, that was the one that avoided a failed request.